**Reply to a colleague building a usage chart**

You asked whether plotting the input tokens we send would show how much of Claude's task budget is gone. It would not, because the two lines measure different things.

We use task budgets on the Claude API with `claude-opus-5-6` (beta, header `task-budgets-2026-03-13`). The `task_budget` gives Claude an advisory token allowance for an agentic turn. What gets counted is the material in front of the model: its thinking, its tool calls, their results and its text. Our payload is another matter. It grows because we resend the conversation on each request, and that repeated portion is not deducted again.

Anthropic's three-request security audit gives concrete numbers. Take its second request. The client transmits about 7,800 input tokens, and the budget drops by 6,800. Those figures look close, but they are built from different parts. The payload is the earlier messages plus a tool result. The charge is the unseen 2,800-token `npm audit` result plus 4,000 tokens Claude then produces: thinking and another tool call, `grep -rn "eval(" src/`. The rule is unseen content plus generated tokens.

By the third request the gap is obvious. Roughly 13,000 input tokens go out (full history and a second tool result), while just 7,200 are charged.

Summing across the run fails too. Transmitted input came to about 20,820 tokens against 19,000 counted, and the prompt-cached input on the second and third requests was larger still.

One more constraint affects your chart: the countdown is visible only to the model. The response `usage` object has no `task_budget` information, and the SDK offers no accessor for it. Please label the series "input tokens sent" so nobody reads it as budget spend.